While writing typed models for Claude's export events, a backend developer defines one shared enum for how broad an export was and reuses it on all three event classes. A reviewer asks whether the allowed values really match across them.

They do not. In the Compliance API activity feed (`GET /v1/compliance/activities`), the optional `scope` field lists different values depending on the activity type:

| Activity type | Listed `scope` values |
|---|---|
| `org_data_export_started` | `"member_own_data"`, `"organization"`, `"unspecified"` |
| `org_data_export_completed` | `"member_own_data"`, `"unspecified"` |
| `org_data_export_accessed` | `"member_own_data"`, `"unspecified"` |

Only the started activity includes `"organization"`. An enum copied from the completed or accessed shape would lack that value when applied to `org_data_export_started`. On all three types `scope` is optional and may be null, so the models should allow for that too.